The solo maker of a comic-translation app keeps a browser tab open and refreshes it to see whether his agent has finished a chapter. A friend says that the platform can call his server instead, but that the capability hasn't joined the standard API yet. He asks how anyone uses something in that state.

Beta headers are the way in. A beta header gives access to experimental features and new model capabilities before they become part of the standard Claude API. The capability his friend means is webhooks in Claude Managed Agents, in beta on every model, and its required header is `managed-agents-2026-04-01`.

In the Python SDK, the helper that verifies a delivery's signature and parses it sits under `client.beta`, as in this Flask handler excerpt:

```python
client = anthropic.Anthropic()  # reads ANTHROPIC_WEBHOOK_SIGNING_KEY from env
event = client.beta.webhooks.unwrap(
    request.get_data(as_text=True),
    headers=dict(request.headers),
)
```

It raises on invalid signatures or payloads over 5 minutes old.